# Choosing how to limit a custom classifier's cost in Claude Approvals

Claude Approvals (public beta, Team and Enterprise plans) can make a pull request rule depend on a custom classifier, a question for a model that you define in `.claude/classifiers/<name>/def.yml`. You have four controls over what it costs: a cap per run, a cap per month, the model, and the number of runs.

**You want a ceiling on any single run.** Add a `budget` to the classifier's `def.yml`:

```yaml
budget: { cost: 5 }
```

The number is in whole US dollars, and a definition with no `budget` is capped at $10. Approvals stops the run once its estimated spend reaches the cap, so the bill can still come out higher. Below $5, a run on a large pull request can stop before it answers.

**You want a ceiling on the month.** Set a spend limit for classifier runs at **Organization settings > Usage** (claude.ai/admin-settings/usage). This setting takes an Owner role, so ask an Owner if you don't hold it.

**You want each run to use a lower-cost model.** Change `model` in `def.yml`, for example from `opus` to `sonnet`:

```yaml
model: sonnet
```

**You want fewer runs.** Every merged edit to `def.yml` or `prompt.md` makes the classifier run again at each open pull request's next evaluation, such as a push or a rerun. Put your edits to those files in one pull request. That includes a `budget` or `model` change, because both are edits to `def.yml`.